**An irreversible removal with a confirmation step**

Some cleanup in Claude Code on the web can't be taken back. When a cloud session vanishes from claude.ai/code for good, with no undo available afterward, the action responsible is deleting the session. Because the result is permanent, check that you have picked the right session when the confirmation prompt appears; every deletion of a cloud session is preceded by that prompt.